**Q: First time trying Claude's browser use tool. What has to be in my opening request?**

Two things: the toolset entry in `tools`, and a user prompt that calls for working with webpages. The entry has the type `browser_toolset_20260801` and no `name`. Other tools can sit beside it in the same array, but they are optional. With the Python SDK and the Messages API, a minimal request looks like this:

```python
client = anthropic.Anthropic()

response = client.messages.create(
    model="claude-opus-5-6",
    max_tokens=2048,
    tools=[{"type": "browser_toolset_20260801"}],
    messages=[
        {
            "role": "user",
            "content": "Open example.com/docs and tell me how to get started.",
        }
    ],
)
```

This request only starts the loop. Your application still has to run the browser calls that come back and return their results.